**Q: A few tests fail on our translated code. With the Claude Code Migration Kit I figured Claude could skip them for now to clear the queue. Fine?**

No, the CLAUDE.md of Anthropic's Claude Code Migration Kit forbids skipping, deleting or weakening a test to make a queue shrink. Its rule is that the old code is the spec, and the old code stays runnable until behavior matching (Step 6) is done. A test that fails on the new code gets run on the old code before anyone classifies it. If it fails there too, the failure is inherited rather than caused by the migration. Tests that are slow but passing go in a ledger, not a commit.